**One refresh at a time per customer, across threads and replicas**

From the read of a customer's stored tokens to the write of their replacements, Anthropic's Python sample for Claude Platform Linked billing (Claude Platform OAuth, in beta) lets only one thread work on that customer's connection. The protection stops at the process boundary: other replicas of the service never see the lock, so a multi-replica deployment must add one that every replica shares. The sample leaves that shared lock to the developer. What it does include is a `threading.Lock` per connection ID, kept in a dictionary named `connection_locks`.

```python
connection_locks = defaultdict(threading.Lock)  # one lock per connection ID
```